**Q: Why YAML? Couldn't an MCP SEP just list its tested requirements in a paragraph of the pull request?**

Under SEP-2484, the Model Context Protocol proposal created 2026-03-27, the traceability file (`sep-NNNN.yaml`, which maps a SEP's normative requirements to conformance checks or exclusions) is structured data, and that brings two practical benefits. Tooling can take a failing check and link it back to the specification section behind it. The conformance CLI can also report coverage for each SEP. In the format, a row ties a `check` identifier such as `sep-1234-foo-present` to the requirement's `text`, and the file as a whole carries the `sep` number and a `spec_url`.